An HTTP 400 status from the Claude API's beta Get a Model endpoint (`GET /v1/models/{model_id}`) does not by itself distinguish the endpoint's two listed error codes, because they share that status. The response body tells them apart through the field `error.details.error_code`. Error handling should also allow for the general HTTP errors, which any method can return. The two endpoint-listed values of that field are `organization_on_hold` and `claude_code_key_creator_not_member`.